Which skills, agents, hooks, MCP servers, and LSP servers does a Claude Code plugin ship with? Running `claude plugin details <name>` in your shell on a loaded plugin answers that question. The output opens with four pieces of information about the plugin (name, version, description, and source), and the list of those components follows under the heading `Component inventory`.